**How to add a morning greeting to the email-agent demo**

The email-agent demo (anthropics/claude-agent-sdk-demos) runs TypeScript scripts called listeners, which react to events. Most events concern mail, but `scheduled_time` fires at set times on a cron basis, which suits a daily message. These steps follow the demo's "Daily Morning Summary" example.

**1. Create the file.** Place it in `agent/custom_scripts/listeners/` and export a `config` whose event is `scheduled_time`.

```typescript
import type { ListenerConfig, ListenerContext } from "../types";

export const config: ListenerConfig = {
  id: "daily_summary",
  name: "Daily Morning Summary",
  enabled: true,
  event: "scheduled_time"
};
```

**2. Write the handler for a time payload.** A scheduled handler is called with `{ timestamp: Date, cron?: string }` and a `ListenerContext`, the object that provides `notify` and the email actions. It does not receive an `Email`. The example declares only the field that it uses.

```typescript
export async function handler(data: { timestamp: Date }, context: ListenerContext): Promise<void> {
  await context.notify(`Good morning! Daily summary for ${data.timestamp.toDateString()}`);
}
```

The date in the greeting comes from `data.timestamp.toDateString()`.

**3. Set the schedule elsewhere.** `ListenerConfig` has the fields `id`, `name`, `description`, `enabled` and `event`, and none of them holds a cron expression. The timing is the job of the scheduler implementation. For this listener, put `"0 9 * * *"` in the scheduler configuration so that it runs at 9am each day. The demo records that expression in a comment above the handler, which tells readers the intended timing but does not set it.